**I computed SHA-256 over the ECDSA public key for our Access Transparency log. What should it equal?**

If you hashed the DER `SubjectPublicKeyInfo` of the current signing key, the result should be:

```text
1dff5fe420d49743fe444a04fc17f818eea856699dec2ebbc24df15602c74a58
```

That is the fingerprint Anthropic publishes for the transparency log's current signing key. Its algorithm is `ecdsa_p256_sha256`, and it has been signing checkpoints since 2026-08-17. The first 4 bytes of the fingerprint, `1dff5fe4`, form the key hash, the short selector at the start of a decoded checkpoint signature that tells a verifier which key to use. Match all 64 hex digits when deciding whether to trust the key, because the short hash only selects. The transparency log is a beta feature read through the Compliance API.